**The `/less-permission-prompts` skill**

`/less-permission-prompts` is a skill that arrived in Claude Code 2.1.111 on April 16, 2026. It scanned transcripts looking for common read-only tool calls, covering both Bash commands and MCP (Model Context Protocol) tools. From what it found, it proposed a prioritized allowlist intended for `.claude/settings.json`. The output was a proposal, and the calls it looked for were read-only ones.

```
/less-permission-prompts
```